**Why a parser that checks `has_more` keeps working for some agent requests**

Code that reads `has_more`, `first_id` or `last_id` from a Files API list can go on finding them after `files-api-2025-04-14` is removed, if one other header is present. In that case the list returns the three older fields for compatibility and adds `next_page`, while everything else follows the stable shapes. The extra fields disappear under later Managed Agents beta versions, which return the plain shape. The header value responsible is `managed-agents-2026-04-01`.